**Writing a Python helper to classify Claude API failures. What's the safest test for the 400 you get when history before a thinking block was edited?**

Test the error's `message` text for one phrase:

```python
def is_prefix_failure(message: str) -> bool:
    return "The block is bound to a different conversation" in message
```

Models with preserved thinking, such as `claude-opus-5-6`, run a prefix check that fails a thinking block when content before it has changed. The structured fields can't single out this failure. Its type is `invalid_request_error`, which every 400 error shares, and it has no `error.details.error_code`. Text matching is normally discouraged, and this error is the exception. Keep the match to that phrase, because everything else in the message can change, including the sentence that names what changed.